The team behind a Mac journaling app has written prompts, streamed replies and tool calls against Apple's on-device model. They want to try Claude and fear rewriting every call site.

That rewrite is unnecessary with Claude for Foundation Models, a beta Swift package for the OS 27 betas. It makes Claude conform to `LanguageModel`, the protocol that Apple's Foundation Models framework defines for models. As a result, Claude is driven through `LanguageModelSession`, the very API the team already uses. Calls to `respond(to:)` behave the same way, and so do streaming, guided generation and tool calling. Only the model passed to the session changes:

```swift
let model = ClaudeLanguageModel(
  name: .sonnet5,
  auth: .apiKey(ProcessInfo.processInfo.environment["ANTHROPIC_API_KEY"] ?? "")
)
let session = LanguageModelSession(model: model)
let response = try await session.respond(to: "Summarize this week's entries.")
```

The API key shown here is for development.